`iss` is the parameter that identifies the issuer in an authorization response, as defined in RFC 9207. In the Model Context Protocol (MCP) authorization flow for HTTP-based transports, version 2026-07-28, the authorization server redirects the browser to the client's callback after the user authorizes, with an authorization code and `iss`. The MCP client validates `iss` against the issuer it recorded earlier, and it does so before sending the token request. Including `iss` is a SHOULD for MCP authorization servers.